What Anthropic personnel are allowed to access, and for which purposes, is settled by two things: the customer's agreement with Anthropic and the Usage Policies. No audit feature changes that. An organization hoping to limit or widen that access by switching on logging will find the purposes unchanged afterward. What it gains is visibility, in the form of `anthropic_access` events in the Compliance API Activity Feed for each human view of covered content, which is the job of Access Transparency.